The `read:academy` scope grants an Enterprise Admin API key read access to Claude Academy enrollments through the Admin API. Those enrollment records include members' email addresses, so a key holding this scope can see them. In Claude Enterprise, only the primary owner can select `read:academy`, because an organization owner is limited to Compliance API scopes.